**Showing activity while Claude Opus 5.6 or Claude Sonnet 5.6 is still thinking**

A user interface that streams from the Claude API may have no thinking text to display during a long stretch of reasoning. With Claude Opus 5.6 and Claude Sonnet 5.6 this is expected: summary text follows the end of the reasoning, whatever the request sets, and the client should leave the stream connected. For a progress indicator, stream the estimated token count (beta). For a view of Claude's current subject, swap summaries for thinking titles (also beta), set with:

```json
"thinking": { "display": "titles" }
```